**The `.claude` folder permission option in Claude Code**

The `.claude` folder permission option lets Claude Code edit files in the project's `.claude` folder, or in `~/.claude`, for the session. Version 2.1.265, released on September 8, 2026, updated the wording of the option so that it says what it actually allows. The scope it describes is editing files in those folders, and the duration is the session.